**Row 9 is an "Expected" verdict, so I figured its placeholder can always close silently in the Compliance API Security posture check. Correct?**

There is one case where a person should see it. Row 9 applies when the newest stored Activity Feed activity is `attested`, `changed`, or `renewed` with `accepted_risk`, while the Security posture endpoint returns `attestation` `null` and `status` `passed`, `matches_profile`, or `exceeds_baseline`. You store a placeholder, a stand-in record keyed on the control. If it later resolves because the attestation shows as `failed_check_accepted_risk`, flag it for review once: the accepted risk is now in effect.